Copying a request's `thinking` setting into each fallback entry can break a Claude API call that uses the server-side fallback beta. Although `thinking` is a supported field on a `fallbacks` entry, one type is barred there and returns a 400 `invalid_request_error` saying it "cannot be set on a fallback entry". Give the entry another type, or set the barred one on the request's top-level `thinking`. The barred type is `between_tools`.